**How to Deploy and Roll Out the Claude Apps Gateway**

The Claude apps gateway is Anthropic's self-hosted control plane for Claude Code on Amazon Bedrock and Google Cloud. These steps follow Anthropic's June 29, 2026 announcement.

**What runs where.** The gateway is one stateless container, deployed on Linux on your infrastructure, with a PostgreSQL database behind it. Anthropic builds and ships it inside the same `claude` binary that developers already install.

**What it signs in against.** The gateway acts as an OpenID Connect (OIDC) relying party, so developers are authenticated against your Identity Provider (IdP). That provider can be Google Workspace, Microsoft Entra ID, Okta, or any standards-compliant OIDC provider.

**Deploy the gateway**
1. Download the Claude Code CLI binary.
2. Point `gateway.yaml` at your OIDC issuer and at your upstream credential, which the gateway holds for routing inference.
3. Register one OIDC app in your IdP.

**Roll it out**
1. On client machines, configure two parameters in `managed-settings.json`: `forceLoginMethod` and `forceLoginGatewayUrl`.
2. Clients connect to your gateway on first boot.

**What developers get.** Since gateway and client are built together, the `/login` flow is gateway-aware and the client applies managed settings automatically at sign-in. The gateway issues a short-lived session, and no long-lived secrets sit on developer machines.